Work done in a one-to-one direct message with Claude in Slack runs on your own Claude account, and the usage is billed to your seat. That billing explains why Claude Tag can stop partway in a DM and write "You've reached your individual extra usage limit, so I couldn't finish this turn." The cap behind that sentence is neither a Claude Tag spend limit nor the organization's extra usage limit; it is your individual extra usage limit.